**No server yet? A tunnel will not supply one**

Looking for somewhere to host an MCP server? Claude Platform's MCP tunnels are not that place. Deploy one or more servers inside your private network yourself, and the tunnel then serves as the route to them. Because the feature is in research preview, trying it also depends on an access request submitted at claude.com/form/mcp-tunnels.